**Q: Plugin marketplaces in Claude Desktop on 3P: GitHub only?**

No. Every entry in the managed-configuration key `allowedPluginMarketplaces` (since version 1.17377.1) has a required `source` field with three possible values:

- `github`: a GitHub repository. `repo` is required, in owner/repo form, and is case-insensitive. The in-app configuration window calls this **GitHub**.
- `git`: a Git remote. `url` is required and holds the HTTPS remote of the repository. The window calls this **Git URL**.
- `url`: a hosted `marketplace.json` file. `url` is required and holds its direct HTTPS URL. The window calls this **Marketplace URL**.

```json
[
  { "source": "github", "repo": "acme/plugins" },
  { "source": "git", "url": "https://git.example.com/acme/plugins.git" },
  { "source": "url", "url": "https://plugins.example.com/marketplace.json" }
]
```